`ANTHROPIC_BASE_URL` on a Kubernetes dispatcher, the component that manages sandboxes in self-hosted Claude Managed Agents, holds the address for reaching your server. When you upgrade from 0.16.0 or earlier, check whether that address answers with a redirect. If it does, set the variable to your server's final address, because the new dispatcher doesn't follow redirects. Stop the dispatcher before editing the value, since changing it while the dispatcher runs can delete sessions' files.